**Halting all of a session's background workflow runs**

To halt every dynamic workflow run (beta) of one session on a self-hosted Claude Managed Agents server, take the `cma-server sched` command that lists open runs and swap `runs` for `end-run <session-id> --all`. Passing a run ID instead of `--all` ends only that run. With Docker Compose, from the directory holding `docker-compose.yml`:

```bash
docker compose exec cma-server sh -ec '
  case "$(uname -m)" in x86_64) plat=linux_amd64 ;; aarch64) plat=linux_arm64 ;; esac
  exec "/opt/cma-server/bin/$plat/cma-server" sched -config /etc/cma-server/config.yaml end-run <session-id> --all'
```

Resuming is impossible afterward. To keep the agent from starting a new run, save the files you need and archive the session.